A greenhouse monitor asks Claude to interpret sensor readings every 20 minutes, using a short, unchanging system prompt. The developer marked that prompt for reuse in the Messages API, but usage never shows anything being read back.

Two standard prompt caching checks apply. The first is timing: calls have to fall within the cache lifetime, which is 5 minutes by default, and a 20-minute gap is well past it. A 1-hour duration is available at additional cost by setting `"cache_control": {"type": "ephemeral", "ttl": "1h"}`.

The second check is size. The content being cached must contain at least the minimum number of tokens for the model and platform in use, and a brief system prompt may fall short. The developer should confirm both conditions and then look at `cache_read_input_tokens` in the response `usage` again.